`lib/anthropic.ts` in Anthropic's Deal Desk workshop on Claude Managed Agents reads the app's `.env` file directly. As a result, an `ANTHROPIC_API_KEY` exported in the shell won't shadow the value in the file. Each of the workshop's apps, `starter/` and `solution/`, has its own `.env`, which `setup.sh` syncs from the `.env` at the repository root.